**Q: I've used growth-pulse on its own and liked the dashboard. Will I see the whole thing inside the marketing-monday brief?**

No, only a small part travels forward. In Anthropic's Small Business plugin, the marketing-monday skill runs `growth-pulse` as its first step, and that step produces five views: channel trend, funnel conversion, campaign return, product performance, and sentiment. The handoff to the merged weekly brief carries three things: the single sentence that explains the period, the biggest drop-off in the funnel, and any product that is carrying the whole trend. The skill instructs Claude not to carry the full five-view dashboard into the brief.